A developer at an energy company is modeling Slack assistant configuration for an internal portal. She plans strict enums that throw an exception on anything outside a fixed list.

That design would be fragile against the Claude Tag API, the beta through which Claude Enterprise organizations manage Claude Tag in Slack. Several fields might gain values at any time:

* `type` on a guest policy or a reply mode
* `type` on a setting's source or a Bundle target
* `type` on a credential's authentication or a domain entry's action
* `error.details.error_code` on an error

The portal should accept an unfamiliar value in any of these fields as a plain string and carry on without failing. Errors have a defined fallback: when the `error_code` is one that the code doesn't recognize, it decides what to do from the response's HTTP status.